The longest stretch of a grades 9–12 science lesson is Investigation, at 20–25 minutes. Two phases follow it at 15 minutes each, Scientific Argumentation and then Explanation/Modeling. The opening Launch Phenomenon takes 5–10 minutes and the Science-Society Connection near the end takes 5, while the closing Formative Check carries no stated duration. These allotments come from the science guidance of the `k12-lesson-plan-creation` skill in Anthropic's k12-teacher-skills repository on GitHub.